**Reference card: four places the number 1.1 appears in Claude data residency**

US-only inference keeps Claude model inference on US-based infrastructure. It can be switched on in several ways, and a factor of 1.1 follows it each time.

| Product | What turns it on | What the factor touches |
| --- | --- | --- |
| Messages API, Claude 4.6 and later models | `inference_geo: "us"` | Price of input, output, cache write and cache read tokens |
| Claude Managed Agents | An agent's model configuration pins `inference_geo` to `"us"` | Price of model requests in sessions running that agent |
| Claude in Microsoft Foundry | An Azure-hosted deployment of type US Data Zone Standard | Price for that deployment |
| Priority Tier commitment | Tokens consumed with `inference_geo: "us"` | Capacity: each token draws 1.1 from the committed TPM |

**Reading the agent row.** The pin lives on the agent, so model requests in its sessions cost 1.1x the standard rate. A session can override the pin at creation, and an agent with no pin follows the workspace's default inference geo.

**Reading the Foundry row.** Foundry doesn't use the `inference_geo` parameter. The deployment type selects US inference, and the multiplier equals the one on the Claude API.

**Reading the Priority Tier row.** TPM means tokens per minute. This row concerns how quickly committed capacity burns down: 2,000 US-only tokens use up 2,200 of it. Pricing multipliers such as prompt caching affect burndown rates on the same principle.

**Where the price multiplier is absent.** Requests sent with `inference_geo: "global"` are charged standard prices.